**After trying an experimental system prompt through `agent_with_overrides`, do I need to roll my agent back so production doesn't inherit it?**

There is nothing to roll back. In Claude Managed Agents, the agent is a persisted, versioned object, and `agent_with_overrides` is the form of the `agent` parameter that replaces parts of its configuration when you create a session. Those overrides are session-local: the agent resource is not modified, and no new agent version is created. In the Python SDK:

```python
session = client.beta.sessions.create(
    agent={
        "type": "agent_with_overrides",
        "id": agent.id,
        "system": "Answer in short bullet points.",
    },
    environment_id=environment_id,
)
```

Only this session runs with the experimental prompt. Production sessions that reference the agent by its ID still get the agent's own system prompt.